**A colleague told me "auto" permissions in Claude Managed Agents means hands-off execution, so I planned to skip approval handling. Is he right?**

He is mistaken. A permission policy governs whether a tool call needs your approval, and under `auto` a call can still pause and wait for a decision. The event loop that streams the session is where you answer it. In the Ruby SDK, a paused call appears as a tool-use event whose `evaluated_permission` is `:ask`, and you reply with a `user.tool_confirmation` event whose `result` is `"allow"` or `"deny"`.

Decide by asking a person or applying your own rule. If nobody is watching the run, answer `deny`. Answering `allow` to every paused call is never acceptable, even as a shortcut to get the hands-off behavior he described.